**How to build sub-queries with the search-strategy skill**

These steps follow the query decomposition procedure that the search-strategy skill in Anthropic's enterprise-search plugin lays out for Claude. A sub-query is a targeted search aimed at one source.

1. **Identify the query type.** Classify the question first, because the type determines the search strategy.

2. **Extract the search components.** List the keywords that results must contain, and note the entities (people, projects, teams, tools), consulting the memory system if it is available. Record the intent signals, meaning decision words, status words and temporal markers. Add the constraints, which are time ranges, source hints and author filters, and the negations, which name what to exclude.

3. **Generate sub-queries.** Write one or more for each available source.

While writing them, prefer semantic search for conceptual questions, exploratory queries and cases where the exact keywords are unknown. Prefer keyword search for known terms, project names, acronyms, phrases the user quoted, and filter-heavy queries using `from:`, `in:` or `after:`.

When a topic might be referred to differently, write several variants:

```
User: "Kubernetes setup"
Queries: "Kubernetes", "k8s", "cluster", "container orchestration"
```

The wiki, which the skill calls by the placeholder `~~knowledge base`, shows the two search modes as two fields. A conceptual query uses `descriptive_query`, exact terms use `query`, and escaped quotation marks match an exact phrase:

```
descriptive_query: "API migration timeline and decision rationale"
query: "API migration"
query: "\"API migration timeline\""  (exact phrase)
```